**Which RAG work is finished before a question arrives**

When a user types a question into a Claude application built on retrieval-augmented generation (RAG), part of the work is already complete. The documents have been cut into chunks, every chunk has been converted into an embedding, and the vector database is holding those lists of numbers. The query triggers the rest: it gets embedded, matched against stored embeddings, and combined with the relevant chunks in a prompt for Claude. The three steps completed beforehand are known as preprocessing.